**Setting up Claude Approvals in observe mode**

Claude Approvals is a GitHub pull request check, in public beta for Team and Enterprise plans as part of Claude Ship, that follows a policy in `.claude/approvals.yml`. Setup begins with the policy in observe mode. In that mode the **Claude Approvals** check shows what the policy would decide, and its title starts with **(observe mode)** to signal that the policy wasn't enforced when the check ran. Observe mode isn't free: reviews and classifier runs are billed to the organization's usage credits. The policy's opening lines set the mode:

```yaml
# .claude/approvals.yml
version: 1
mode: observe
```